Dividing EV by the relevant metric, such as revenue or EBITDA, is how each valuation multiple on a deal comparison slide should be produced, working from the transaction data instead of simply copying a figure. The mean, median, high and low then have to cover every transaction shown in the table. The Pitch Agent plugin's pitch-deck skill sets these rules for transaction comparables slides in its content mapping reference, found in Anthropic's anthropics/financial-services repository.